**Q: Migrating Claude Code from Console to Enterprise. I already unset ANTHROPIC_API_KEY, so nothing else can interfere with /login, right?**

Not quite. Besides `ANTHROPIC_API_KEY`, `ANTHROPIC_AUTH_TOKEN` and `apiKeyHelper`, these also override or bypass Claude Code's `/login`:

- `CLAUDE_CODE_OAUTH_TOKEN`
- `ANTHROPIC_BASE_URL`
- the flags `CLAUDE_CODE_USE_BEDROCK`, `CLAUDE_CODE_USE_VERTEX` and `CLAUDE_CODE_USE_FOUNDRY`

Your shell is not the only place to check, either. Claude Code's own settings files have an `env` block, and credentials can hide there. Open `~/.claude/settings.json` and the `.claude/settings*.json` files inside your repositories, and review their `env` blocks before you sign in to the Claude Enterprise organization.